**Q: My Claude Code plugin scored 1.0 on an eval case. That proves the plugin works, right?**

Not by itself, since Claude might have done just as well without it. `claude plugin eval` separates the two possibilities with a no-plugin baseline: it repeats a case's runs with the plugin absent. You get two scores, `WITH` from the set of runs called the with-arm and `W/OUT` from the without-arm. The gap between them, shown as `Δ`, is the plugin's contribution. When both `WITH` and `W/OUT` are 1.0, the plugin isn't the reason the case passed. Be aware that some cases run only the with-arm, so the baseline isn't produced for every case.